**`invalid_grant`: checks that come before a relink**

`invalid_grant` is an error that a token refresh can return for a Linked billing customer whose connection has a refresh token. It's one of the cases for linking the customer again, but not as the first move. Rule out a suspension, and rule out a cause on your own side. Relink only after both are excluded. The same order holds when a failed refresh made you stop refreshing that customer. Linked billing is delivered through Claude Platform OAuth, which is a beta service.